**A network mistake that stays hidden until the first request**

Priya maintains a billing service. On Monday she set a new proxy address and a certificate path. Claude Code opened without complaint, then her first question failed with a connection error.

Claude Code normally behaves this way. A wrong proxy address or a bad certificate path usually comes to light only as a connection or certificate error on a later request, so a clean launch doesn't prove the values are right.

The exception is a proxy URL that Claude Code can't parse, set in her shell or in `~/.claude/settings.json`. That stops launch with an error naming the variable to fix.

To check her values before sending anything, Priya can start Claude Code with debug logging and read the log, or run `/status` in an interactive session:

```bash
claude --debug
```